AI that works as a natural extension of enterprise developers' existing work, and not as one more system they have to wrangle, is the goal that closes Anthropic's case study on Zencoder, a provider of AI agents for software engineering. The means is described as "automating the boring stuff so you can focus on what matters." Both the goal and the quotation belong to Zencoder's founder, Andrew Filev.